**Q: My understanding is that I can't filter net-new companies by score or CRM data in the Common Room plugin. Have I got that right?**

You have. According to the Prospector usage guide in the Common Room plugin's prospect skill, `ProspectorCompany` records, which represent net-new companies, can be filtered by firmographic and technographic filters only. Score-based and CRM filters belong to the other object type, `Organization`, which represents accounts already in Common Room. For `Organization` records the guide lists all firmographic filters plus signal-based, score-based, segment-based and CRM filters. A request to filter on signals, scores, segments or CRM data is therefore a request that only `Organization` records can satisfy.